CMEK (customer-managed encryption keys) does not re-encrypt what Anthropic already stores for you. Prior chats, files, and sessions remain under Anthropic's key. Your key, which wraps the data keys used for encryption, protects only the data written after it has taken effect, so that moment is the dividing line between the two sets of data.